**Worked example: an AWS team considers Claude Platform on AWS**

Suppose an engineering team already has spending commitments with AWS and wants to start building with Claude. The team reads Anthropic's changelog entry on Claude Platform on AWS, which Anthropic offers as the full set of Claude Platform features with AWS authentication, billing, and commitment retirement, and works through three questions.

First, how will access and oversight work? With Claude Platform on AWS, the team would authenticate with AWS IAM, the AWS identity and access service, and review activity through CloudTrail, the AWS audit service.

Second, how will it pay? Usage would appear on one AWS invoice, and the amount would count toward the commitments the team already holds with AWS. That drawdown of an existing commitment is what commitment retirement refers to.

Third, who operates the service? The team learns that it has a second option, because Claude on Amazon Bedrock remains available. Anthropic frames the choice between them in terms of who runs things. Choosing Claude Platform on AWS means the service runs on infrastructure Anthropic manages, while choosing Bedrock means AWS is the data processor. The team can weigh that difference alongside the IAM, CloudTrail, and invoicing arrangements before it decides which route to adopt.